**Workload identity resources in the Claude Admin API**

The Admin API is the programmatic interface for managing an organization on Claude Platform. Besides members, workspaces, invites and API keys, it manages three resources that support Workload Identity Federation (WIF), and each has its own ID prefix.

| Resource | ID prefix | What it is |
| --- | --- | --- |
| Service account | `svac_...` | A non-human identity. Service account keys and WIF tokens act as it. |
| Federation issuer | `fdis_...` | A registered OIDC identity provider whose tokens may assert workload identity for the organization. |
| Federation rule | `fdrl_...` | A mapping from an issuer's tokens to service accounts and scopes. |

Read together, the three form a chain. The issuer establishes whose tokens count, the rule decides which service account and scopes those tokens map to, and the service account is the identity that ends up acting.

The endpoints for all three resources are stricter about credentials than much of the Admin API. They require an access token that carries the `org:admin` scope. An Admin API key is not accepted there, and neither is a personal key or a service account key.

Before a setup script changes any of these resources, it can find out which organization its credential belongs to by calling `/v1/organizations/me`. In the Python SDK:

```python
client = anthropic.Anthropic()

organization = client.organization.retrieve()

print(f"id: {organization.id}")
print(f"name: {organization.name}")
```

The underlying JSON holds `id`, `name`, and a `type` field whose value is `"organization"`.